**If I refuse the portfolio save in /pre-meeting, will Claude keep nudging me?**

No. The /pre-meeting skill in Claude for Financial Advisors replaces its report of system writes with one verbatim line: *"[platform]'s risk and stress-test analytics aren't in this prep: they run only on a saved portfolio, and nothing was saved there without your OK."*

A different line applies when the analytics platform's security search failed: *"[platform]'s risk and stress-test analytics aren't in this prep: its security search failed, so no position could be keyed and nothing was saved."*

Either line is all Claude says on the matter. It adds no invitation to reconsider and offers nothing that reads a saved portfolio.